**Build with Claude (Claude Academy collection)**

Build with Claude is a collection of learning material on Claude Academy, found at academy.claude.com/collections/build-with-claude. It covers three subjects: Claude Code, the Claude API, and agents. The topics include Claude Code's core workflows, long hands-off sessions, writing skills, parallel subagents, a first API call, building an MCP server, and small evals for testing prompts and choosing a model.